The physician's-assistant prompt is a sample long-document prompt for current Claude models, including Claude 4.6 and later models and Claude Haiku 4.5, and it layers several techniques. It begins with a role and task: "You are an AI physician's assistant. Your task is to help doctors diagnose possible patient illnesses." Three `<document>` elements follow, indexed 1 to 3, holding `patient_symptoms.txt`, `patient_records.txt` and `patient01_appt_history.txt`. The closing instruction has Claude place relevant quotes in `<quotes>` tags and then list diagnostic information in `<info>` tags.